Keeping a model that can't handle async tools in the Claude Messages API means removing every async element from the request. End each running call, replace its first result with one final result, delete its late results, and take the wait tool out of `tools`. Removing the wait tool invalidates the prompt cache from the start. Choosing a model with async tool support is the alternative. A request that does neither is rejected, before Claude is called, with the 400 error `does not support async tools`.